Two lists disagree for a moment at a coffee-subscription company: the signed history of Anthropic's access events holds an entry that the Activity Feed has not shown yet. The on-call developer wonders whether to raise an alarm.

The order of writes on Claude Platform explains it. When an Access Transparency event becomes eligible to appear on the Activity Feed, it is first appended to the organization's transparency log (beta, read through the Compliance API), and only afterward served on the feed. It goes into the log as a leaf, meaning a deterministic serialization of the event's documented fields.

Because the log is written first, an entry can briefly exist there ahead of its feed event, and that gap is not a discrepancy. The log never reveals an event early, since entry waits for eligibility. The developer can compare the two lists again on a later run.